# Specification: a sender loop for late tool results

**Scope.** This specification covers the component that delivers output of async tool calls on the Claude Messages API. A call is async once the application has answered it with a `tool_result` block whose `status` is `"running"`. The API reads the call's state only from the conversation, so the sender tracks running calls itself.

**S1. Addressing.** Output is delivered as a late result: a new `tool_result` block in the next `user` message, with the `tool_use_id` of the original call. For the final result, the sender may omit `status`.

```json
{ "type": "tool_result", "tool_use_id": "toolu_03", "content": "Job 9: index rebuilt." }
```

**S2. Spacing.** The sender never emits a second result for a call until Claude has responded to the previous one. Splitting results over adjacent `user` messages doesn't satisfy this, because the API merges those messages.

**S3. Placement.** The message depends on the conversation's state.

| State when output is ready | Action |
| --- | --- |
| A request is in flight | Keep the output for the message after that request's response |
| Last response has tool calls | Add it to the message that answers those calls |
| Last response ended the turn and isn't empty | Send it, alone if nothing else is pending |
| Last response was empty | Hand off; separate rules apply |
| Last response has a server tool or MCP connector call with no result yet | Hand off; separate rules apply |

**S4. Retention.** While a call is running, its `tool_use` block and every result already sent for it remain in `messages`. No trimming step may drop them, including progress updates that newer output seems to replace.